Logs from a recipe-scaling app show a dead end. A request was refused, the app retried it on another model with a credit token attached, and the Claude API rejected that token. The code has no further branch, so the cook just sees a spinner that never resolves.

A retry that carries a credit token is a fallback credit retry, and Claude Platform has a recovery pattern for the case where the API rejects the token. The application steps down through simpler retries rather than giving up after the rejected one. One condition applies to the whole sequence: the retries should be done without running server tools twice, so the developer has to account for any server tools the request uses. The example "Recovering from a rejected fallback credit retry" demonstrates the step-down with a sample and its result.